A JSON parser crashes on a handful of records in an analytics pipeline that tallies the arguments Claude passes to tools. All the failing records have long inputs. The pipeline reads remote session transcripts from the Compliance API (`/v1/compliance/apps/sessions/remote/{session_id}/messages`), available to Claude Enterprise organizations.

Tool blocks in these transcripts are capped by `tool_use_input_max_bytes` and `tool_result_max_bytes`, each 10,000 bytes by default. Any block cut off by either cap carries `"truncated": true`. A truncated `tool_use` input, meaning the arguments of a tool call, is not valid JSON, which explains the crashes. The pipeline should check `truncated` first and parse inputs only from untruncated blocks. When it needs a cut-off input, it can raise the cap and fetch the transcript again. Setting `tool_use_input_max_bytes=-1` asks for the server maximum of about 1 MiB for each string.